Dental practices subscribe to a supply-reordering service, and each one has a separate account with its distributor. The developer running the service on Claude Managed Agents needs every agent session to act with the login of the practice that started it.

Vaults handle this. A vault is a store of credentials that Anthropic manages and injects at runtime. An application may keep one vault per tenant or user, or a single shared vault, and separate distributor accounts point to one per practice.

1. Create the practice's vault with `client.beta.vaults.create(...)`, in the SDK's beta namespace.
2. Add its credentials with `client.beta.vaults.credentials.create(...)`.
3. Pass the vault's ID in the `vault_ids` array when creating the session.

```json
"vault_ids": ["vlt_..."]
```

Anthropic then refreshes OAuth tokens before they expire, for credentials that have a `refresh` block, and substitutes secrets at runtime. If all practices used one distributor account, a shared vault would do.